The HubSpot integration for Claude has two segment tools and three communication tools in the tool list on its Claude marketplace page. For segments, the tools are `manage_segment` and `query_segments`. For communications, they are `search_communications`, `search_conversations` and `get_conversation_channel_metadata`. The integration as a whole brings HubSpot customer context into Claude.